Whether an agent picks up `settings.json`, `CLAUDE.md`, slash commands and subagents from the filesystem depends on the version of the Claude Agent SDK for Python. From 0.1.0 up to 0.1.53, none of these were loaded automatically. Starting with 0.1.53 the behavior reversed, and they load unless the application opts out. To keep them out on 0.1.60 or later, pass an empty list: `setting_sources=[]`.